**Q: In our litigation-legal `_log.yaml`, the `override` fields under `conflicts` are all null on a matter that cleared normally. That's expected, right?**

Yes. The `/matter-intake` skill in the litigation-legal plugin of Anthropic's claude-for-legal repository populates the `override` fields only on what it calls a Path 3 bypass. In the row that the skill appends to the matter log, the `conflicts` block records the conflicts check with `status`, `method`, `cleared_by` and `cleared_date`, followed by an `override` sub-block holding `by`, `date` and `rationale`. The skill's example row, which uses sample data, shows a cleared matter with the override left empty:

```yaml
  conflicts:
    status: cleared
    method: corporate-legal
    cleared_by: "K. Patel"
    cleared_date: 2026-04-20
    override:                   # populated only on Path 3 bypass
      by: null
      date: null
      rationale: null
```